Every Friday, Aiko messages the leads of a research lab's six Claude projects to ask what new material their groups added that week, then pastes the replies into a spreadsheet. Half of them forget to answer.

The Compliance API can replace the survey. Its activity feed, `GET /v1/compliance/activities`, records a `claude_project_document_uploaded` activity (object `ClaudeProjectDocumentUploaded`) when a document is uploaded to a Claude project.

```
GET /v1/compliance/activities?activity_types[]=claude_project_document_uploaded
```

Both `claude_project_document_id` (the uploaded document) and `claude_project_id` (the project it went into) are required, so Aiko can group uploads by project. Three further fields are optional: `filename`; `inference_hooks_not_checked_reason`, explaining why the document was stored with no verdict from the Inference hooks endpoint; and `purview_sensitivity_labels`, the Microsoft Purview sensitivity labels of the original file. A page can hold fewer than `limit` activities, so she keeps paging until `has_more` is `false`.